Eligible is the status under both HIPAA and zero data retention for the thinking that Claude does partway through a loop of tool calls, known on Claude Platform as interleaved thinking. Only the zero data retention entry carries a caveat, namely restrictions for Covered Models. These statuses are stated for one endpoint:

```text
/v1/messages
```